Each task Claude performs can be paired with a human decision. A person accepts the intent (the statement of what to build) that Claude drafts and signs off the spec it writes. Claude plans and then codes, with a person approving the plan; it runs tests and fixes failures, and a person checks the results. Every pull request gets Claude's review, while a person approves it and the release. Claude diagnoses incidents, a person chooses what to fix, and issues from production return to planning. Anthropic's article "The path to an AI-native SDLC" diagrams this as who does what in an AI-native software development lifecycle.